A developer building on the Agent SDK may supply an allowlist of header variables for HTTP hooks and find that it has no effect. One cause is putting it in the `managedSettings` option, where Claude Code disregards a list that contains entries. The SDK's `settings` option is the right place for it. The key in question is `httpHookAllowedEnvVars`, an array of names such as `["MY_TOKEN", "HOOK_SECRET"]`.